**My understanding is that the athletedata plugin only reads data, so Claude can look at my training but can't do anything on my devices. Is that right?**

Not according to its listing in the Claude marketplace. The athletedata plugin works in both directions. On the reading side, it connects Garmin, WHOOP, Oura, Apple Health and 40+ apps so Claude can analyse your training, your sleep and your HRV (heart rate variability). On the acting side, the same connection lets Claude send workouts straight to your watch, so the plugin covers both analysis of your data and delivery of sessions to your wrist.